Expecting different method names, a developer sketches an adapter class for a genealogy research helper. It would translate the app's existing Claude calls into whatever the Google-facing client wants, and a similar shim is planned for some shell scripts.

The adapter is unnecessary. On Claude Models on Google Cloud (Anthropic managed), a constructed SDK client is called the way `Anthropic()` is: `client.messages.create(...)`, `client.beta.sessions.*` and the rest. In Python, after `pip install -U "anthropic[google_cloud]"`, the construction changes and the call stays:

```python
from anthropic import AnthropicGoogleCloud

client = AnthropicGoogleCloud()
client.messages.create(...)
```

Matching method names don't guarantee matching features. The platform has per-feature limits, so each feature the helper depends on should be checked for availability, and the clients are in beta.

For the scripts, the `ant` CLI has no client to construct. It takes `--google-cloud-project` and `--google-cloud-workspace-id` or the matching environment variables; use the latest `ant`, 1.43.0 or later.